Samuel is piloting Claude Desktop 3P at an engineering firm. He wants the combined chat and task experience off for most staff for now, but on for the project managers who are testing it.

The Enterprise Admin Console controls this with the **Unified Claude** switch. Unified Claude puts chats and longer tasks in one experience. For the organization-wide value, Samuel opens **Organization settings > Desktop 3P > Capabilities**, finds the switch under **Allowed surfaces**, turns it off, and clicks **Save changes**. The switch sets the `desktopHome` setting to `standard` or `off`. Turning it off turns off the Claude tab and leaves Code unaffected.

For the project managers, he uses a permission policy, which gives one group different settings. Each group's policy has its own **Unified Claude** switch, so he turns it on in theirs at **Organization settings > People > Permission policies**.